**What is Pensive, and what does it actually sell?**

Pensive is a small education company based in North America that builds AI teaching assistants for higher education on the Claude Platform. Anthropic's customer case study on Pensive describes two main products. The first is an AI Grader, which the case study says reduces grading time by half. The second is an AI Tutor, which gives students a personalized learning experience 24/7 and is used at top universities. The grader mainly serves instructors, while the tutor is what students work with directly, so the company covers both sides of a course.